To check that Claude trace data still reaches its monitoring tool, an online auction house runs a small job that counts arriving traces each hour and raises an alarm at zero. Quiet nights with no bidders set off false alarms.

A more direct signal comes from Claude Platform itself. OpenTelemetry API tracing sends data to a telemetry destination, and the telemetry destinations API returns information about that destination. Its responses include two fields worth reading here: `state` and `delivery_health`. The hourly job can make a list request for the destinations and inspect those two fields, instead of inferring trouble from low traffic.

The developer should write the alarm condition against the response fields as the reference describes them. That reference is under the beta path of the API docs, at `https://platform.claude.com/docs/en/api/beta/organization/telemetry_destinations.md`, and it covers `state` and `delivery_health`.